One added line broke a gym's class-schedule announcer, which had been calling Claude without trouble. The developer wanted a typed holder for each session, and she placed it directly under the `using` lines of `Program.cs`, above the code that creates the Anthropic C# SDK client. The compiler now reports CS8803: top-level statements must precede type declarations.

Top-level statements are the lines written straight into the file with no surrounding class. A `record`, `class` or `struct` defined above them, for instance above `var client = new AnthropicClient()`, will not compile. Every type definition moves to the end of the file, after the last top-level statement:

```csharp
using System;
using Anthropic;
using Anthropic.Models.Messages;

var client = new AnthropicClient();
var session = new GymClass("Spin", "Tuesday");

var message = await client.Messages.Create(new MessageCreateParams
{
    Model = "claude-opus-5-6",
    MaxTokens = 1024,
    Messages = [ new UserMessageParam { Content = $"Announce {session.Name} on {session.Day}." } ],
});

Console.WriteLine(message);

record GymClass(string Name, string Day);
```